After fifteen years of backend work, a senior developer is puzzled that a coding agent keeps building something other than what he meant, and he suspects the model is at fault. David Loker, VP of AI at the code review platform CodeRabbit, placed the cause upstream of the model. In Anthropic's May 27, 2026 article on CodeRabbit, he said developers internalize knowledge as they gain experience and then assume the AI system implicitly understands it too: "We're not even aware that we're assuming those things." Requirements that feel obvious never get written down. The agent fills those gaps with whatever it considers plausible, and that guess often diverges from what the developer had in mind. On Loker's account, the place for this developer to look first is what his prompts leave unsaid.